An elevator-maintenance dispatcher's engineer sees every fresh access record fail its proof check and wants to upgrade without destroying evidence. The tool is `axt-verify`, which verifies the Access Transparency transparency log (beta). When all new events fail together because the inclusion proof does not reproduce the signed root hash, and the installed release is not the newest, the order is: copy the state file, keep that copy along with the failing output, then run the newest release on the original `--state` file.

```bash
STATE=/var/lib/axt-verify/25f6429a-3293-49bf-afed-cb312911554b.state
cp "$STATE" "$STATE.copy"
go install github.com/anthropics/axt-verify/cmd/axt-verify@latest
axt-verify --org 25f6429a-3293-49bf-afed-cb312911554b --state "$STATE" run
```

Installing needs Go 1.27 or newer. Failures that persist after the upgrade, or that came from the newest release to begin with, are a security finding to report to the Anthropic account representative or Anthropic support.